`<new-directory>` is the placeholder for the full path of the new archive's `compose` directory when you switch a self-hosted Claude Managed Agents stack to a new release on Docker Compose. It appears in two commands. Run the first from the old Compose directory; it confirms that the new `.env` exists and stops the old stack. The second builds and starts the new stack and waits until the server is healthy.

```bash
ls "<new-directory>/.env" && docker compose down
cd "<new-directory>" && docker compose up --build -d
```

Never add `-v` to `docker compose down`: it deletes your database.